**Factory and its Droids**

Factory is an autonomous software engineering platform that is powered by Claude and appears as a listing on the Claude Marketplace. The listing states its purpose in one sentence: "Factory helps enterprises continuously build and operate production software through governed autonomous engineering." That description names enterprises as the customers. It also covers two activities, since building production software and operating it are both included, and it presents them as continuous work.

The agents that carry out this work are called Droids, and they are powered by Claude. According to Factory's listing, Droids understand codebases and execute work across planning, coding, review, testing, documentation and incident response. The listing ends this list with "and more," so the six named activities are not given as a complete set. They range from work done before any code is written, such as planning, to work on software that is already running, such as responding to an incident.

Droids are not tied to a single interface. They operate in five named places: the terminal, the IDE, the web, the desktop and CI/CD. An IDE, or integrated development environment, is the application in which developers write and edit code. CI/CD stands for continuous integration and continuous delivery or deployment, the automated pipelines that build, test and release software. Across these environments, Droids work with context drawn from two origins, the repositories that hold the code and the tools that have been connected to Factory.